**Q: Claude built a pipeline chart in my doc from Salesforce. Since the app is connected, the chart stays live, correct?**

No. In Claude Docs, charts and diagrams don't update on their own, even when the data comes from a connected app like Salesforce or Google Sheets. To refresh your chart, ask Claude to pull the latest data.

What Claude does is build the visual when you request it. Instead of pasting in screenshots, you can ask for a chart, diagram, graph, or timeline, and Claude pulls the data from your connected apps and builds it in the doc. If the Salesforce numbers change afterward, the chart stays as it was until you ask for a refresh.